**When to call Google Cloud support during a sandbox migration recovery**

All objects of an Agent Sandbox resource type could become unreadable during one recovery procedure for self-hosted Claude Managed Agents on GKE. It concerns clusters that upgraded to 1.37.2-gke.1325000 with the `v1beta1` migration incomplete. You may skip Google Cloud support only if the migration's patch loop had already stored every object as `v1beta1`, and it did so while the cluster ran 1.36.3-gke.1767000 or a later 1.36 version. In any other situation, consult support before fixing the stored versions, that is, before patching the CRDs' `status.storedVersions` to `["v1beta1"]`.